**`compose.config.yaml` and its Kubernetes counterpart**

`compose.config.yaml` holds the server settings of self-hosted Claude Managed Agents when it is deployed on Docker Compose. On Kubernetes, the same kind of setting goes in the server values file, `cma-server-values.yaml`, under the `server.config` key. Upgrade items that are marked Kubernetes refer to chart values instead of server settings, and chart values are placed outside `server.config`.